**Q: `excludedCommands` vs `allowUnsandboxedCommands` in the Python Agent SDK sandbox: same thing?**

They differ in who takes the command out of the sandbox. An `excludedCommands` entry, such as `"docker *"`, is your decision: when the entry applies, the call runs unsandboxed automatically with no model involvement. The list defaults to `[]`.

`allowUnsandboxedCommands` (default `True`) only lets the model ask. The model has to set `dangerouslyDisableSandbox: True` in the tool input, and Claude Code then evaluates permissions for that request, which may reach your `can_use_tool` handler. A command that runs with that flag has full system access.

```python
sandbox = {
    "enabled": True,
    "excludedCommands": ["docker *"],  # no model request needed
    "allowUnsandboxedCommands": True,  # model may request it
}
```